**What's the data handling status of Claude's bash tool? ZDR? HIPAA?**

The bash tool is eligible for both zero data retention (ZDR) and HIPAA readiness. One condition attaches to ZDR: restrictions apply to Covered Models, so check whether the model you call falls in that group. The eligibility applies to the `/v1/messages` endpoint used with the `bash` tool.

The bash tool is a client-side tool that runs in your environment. Claude names a command in a `tool_use` block, your application executes it in a bash session it owns, and the output goes back to Claude in a `tool_result` block.